# Questions and Answers: Discounts on Claude Plans

**Can I ask Anthropic's Support team for a coupon on Claude Pro?**
No. Support cannot issue one-off discounts or coupons, and Anthropic keeps no standing discounts that are available upon request.

**Do Max or Ultra have a reduced rate that Pro lacks?**
They do not. None of the individual Claude plans (Pro, Max, and Ultra) has standard discounted pricing.

**Is there any way to pay less for Pro than the monthly rate?**
Yes. Choosing the annual subscription saves money. It is billed once yearly at a discounted rate.

**Does Anthropic ever run promotions?**
Occasionally. These are limited-time offers, and when one is available it is typically announced through Anthropic's official channels. Following the official social media accounts or signing up for the newsletter is the recommended way to hear about future offers.

**I work for a nonprofit. Does that change anything?**
It can, for the organization. Through Claude for Nonprofits, eligible nonprofit organizations can get discounted pricing on the Team and Enterprise plans. The individual plans, including Pro, still have no standard discounted pricing.

**What if I don't want to pay at all?**
The free version of Claude is open to anyone in a supported location. Go to claude.ai and sign up using an email address.